A freight-routing company wants to know how short its coding agent's replies can be before fixes start failing, and an engineer needs a test design to copy. On Claude Platform, the setting in question is the output cap, the limit on how many tokens the model may write in a single turn.

Anthropic measured it on an internal set of about 130 repository tasks, using a plain API agent loop and one attempt per task. Three caps were compared: 16,384, 64,000 and 128,000 tokens. Claude Fable 5.1 ran on August 20, 2026, and Claude Opus 5.5 on September 19, 2026. In the Claude Opus 5.5 and Claude Fable 5.2 runs, a turn that reached the cap ended its attempt. The engineer can mirror this design on the company's own tasks: run each one at the three caps and stop an attempt when a turn hits the limit.